**Does Claude handle handwriting?**

*I take all my class notes by hand and would love a typed copy. I figured this only works on printed text, though. Am I out of luck?*

Claude can transcribe handwritten text from an image. The Claude Cookbook transcription recipe, a Python notebook configured for `claude-opus-5-5`, sends a picture of handwritten school notes with the prompt "Transcribe this text. Only output the text and nothing else." The recorded output is plain text that keeps the numbered lists and line breaks. It starts like this:

```
Levels of Cellular Organization
1) Cells group together to make tissue.
2) Tissues group together to make an organ.
```

To do the same, send your notes as an image block followed by that instruction.